A shell command run in Anthropic's beta Managed Agents API follows the runner-wide tool timeout unless the call gives its own limit. That per-call limit is a number of milliseconds that cannot go below 0, and a value of zero has the same effect as leaving it out: the runner-wide timeout applies. The `bash` tool of the `agent_toolset_20260401` toolset takes this limit in its `timeout_ms` field.

```json
{
  "command": "pwd",
  "timeout_ms": 0
}
```